Stopping the threads already running in Claude Code projects (public beta) across a Team or Enterprise organization requires action from members. A thread on a member's own computer stops when they quit the desktop app or `claude remote-control`, depending on which one connected the folder. Cloud threads stop when the member pauses the project, which they resume once Projects are turned on again. These steps are needed because running threads carry on uninterrupted when the organization turns off **Project coordinator**.